A refresh-only plan, run as `terraform plan -refresh-only`, belongs in the same scheduled drift check as `terraform plan` when you manage Claude Platform resources with the Anthropic Terraform provider. Its job there is to surface a federation rule that was enabled in another workspace outside Terraform. It has one limit: once any `terraform apply` has run after that change, the refresh-only plan no longer shows it.

```bash
terraform plan
terraform plan -refresh-only
```